Five kinds of request setup make the Claude API reject a call that asks for zero output tokens. Streaming with `stream: true` is one, and extended thinking with `thinking.type: "enabled"` is another. Setting `output_config.format` counts as well, as does a `tool_choice` whose type is `"tool"` or `"any"`. The fifth is submitting the call within a Message Batches request. Each produces an `invalid_request_error` when paired with `max_tokens: 0`, the value used to pre-warm the prompt cache, so a pre-warm must be free of all five.